**A surprisingly small input count on a cached Claude request**

A Claude API request with 200,050 tokens of input can report a count of just 50 in one usage field. That happens when a 200k-token document comes from the prompt cache and a 50-token question follows it: `cache_read_input_tokens` shows 200,000 and `cache_creation_input_tokens` shows 0. Anyone tracking costs or rate limit usage needs all three numbers. The field holding 50 is `input_tokens`, which under prompt caching covers only uncached content following the last cache breakpoint.